State files, with the `.tfstate` extension, stay out of commits in any project that uses the Anthropic Terraform provider (`anthropics/anthropic`). State belongs in a remote backend that only the applying pipeline can read. Saved plans need care as well: treat them as secrets, since a saved plan records the value of every variable that isn't ephemeral. The same handling extends to any state or plan artifact that exists in CI.